**Third argument to `ResultsStreaming`? Claude Go SDK, I'm passing `ctx` and the batch ID.**

It wants `anthropic.MessageBatchResultsParams{}`. In the Go SDK for the Claude Message Batches API, every service method that takes a batch ID takes a params struct right after it, and you pass that struct even when it has nothing in it.

Each method has its own type, so `Get` needs `anthropic.MessageBatchGetParams{}` in the same position:

```go
batch, err = client.Messages.Batches.Get(ctx, batch.ID, anthropic.MessageBatchGetParams{})

stream := client.Messages.Batches.ResultsStreaming(ctx, batch.ID, anthropic.MessageBatchResultsParams{})
defer stream.Close()
```

The order is always the context, then the batch ID, then the struct. Canceling a batch follows the same pattern, with `client.Messages.Batches.Cancel(ctx, batch.ID, anthropic.MessageBatchCancelParams{})`.